Two workspaces, one for each storefront, share a single trust rule at a stationery shop, and its greeting-card verse writer fails to get a Claude API token. The developer supplied three identifiers and assumed that was the full set.

Three are always required in a Workload Identity Federation token exchange: the federation rule ID (`fdrl_...`), the service account ID (`svac_...`) and the organization ID. A rule that covers more than one workspace also needs the workspace ID, or the exchange fails. The service account must be a member of that workspace. In the Python SDK:

```python
from anthropic import Anthropic, WorkloadIdentityCredentials, IdentityTokenFile

client = Anthropic(
    credentials=WorkloadIdentityCredentials(
        identity_token_provider=IdentityTokenFile(
            "/var/run/secrets/anthropic.com/token"
        ),
        federation_rule_id="fdrl_...",
        organization_id="00000000-0000-0000-0000-000000000000",
        service_account_id="svac_...",
        workspace_id="wrkspc_...",
    ),
)
```

Adding the `workspace_id` line tells Anthropic which storefront's workspace the token is scoped to.